**Say a key contract comes in just below our dollar threshold. My understanding is that the material-contract-schedule skill leaves that call to a person. Correct?**

Correct. The material-contract-schedule skill in Anthropic's claude-for-legal repository tells Claude to flag three edge cases for human decision, and yours is the first: a contract just under the threshold in the Material Contract definition (the skill writes it as "$X-1") that is important to the business. The second is a contract that meets a prong of the definition but is being terminated anyway. The third covers oral agreements or side letters that may or may not count.